`/anthropic/v1/memory_stores` is the collection path of the beta Memory Stores API in Claude Managed Agents for Amazon Bedrock. It accepts two methods. A POST request to it creates a memory store, and a GET request to it lists memory stores. Neither request includes a `memory_store_id` in the path.

```
POST /anthropic/v1/memory_stores    # Create a Memory Store
GET  /anthropic/v1/memory_stores    # List Memory Stores
```